**We're stuck running at the tunnel client limit on Helm. How should MCP tunnel rollouts be configured?**

For a Claude Enterprise MCP tunnel install that must run at the tunnel client limit, choose a strategy that stops an old pod first and starts the new one afterward. Add `strategy` beneath the `gateway` key already in `values.yaml`, then apply the change:

```yaml
gateway:
  strategy:
    type: RollingUpdate
    rollingUpdate: {maxSurge: 0, maxUnavailable: 1}
```

Check your replica count first. With a single replica, this strategy leaves the cluster without a connection while the rollout runs, and if the new pod can't connect, the outage continues.